Different questions about Anthropic's Access Transparency transparency log, a beta Compliance API feature that records events in append-only signed form, lead to different public documents. A question about how a tile, entry bundle or checkpoint is formatted on the wire goes to C2SP tlog-tiles and C2SP signed note. Anyone asking how the Merkle tree works, or how inclusion and consistency proofs are computed, turns to RFC 9162. For how the JSON in a leaf (an event's log entry) is canonicalized, the reference is RFC 8785.